**Briefing: How Zocks Fits with a Firm's Systems**

These questions cover how Zocks, a Claude-powered AI assistant for financial advisors, works alongside a firm's software. The answers reflect Zocks's own description in its Claude Marketplace listing.

**What data does Zocks create?**
It builds one client profile out of what clients tell advisors, and the entire firm can act on it. Zocks uses the profile to spot growth opportunities and service gaps across the book (the firm's existing clients), to flag life events for outreach, and to keep plans, follow-ups, and CRMs (customer relationship management systems) current automatically.

**Does it work with tools the firm already has?**
Yes. Zocks both reads from those tools and writes back to them. The company says the controls and reporting for an organization-wide deployment are included.

**What changes in an advisor's routine?**
Four tasks move to Zocks: preparing the advisor, taking detailed notes, updating systems, and drafting the follow-up. Zocks's claim is that admin work goes away firm-wide rather than only for early adopters, so that every advisor becomes as productive as the best one.

**Can a firm extend it?**
A firm can link Zocks client intelligence to its own internal tools and AI agents. It can also create workflows of its own, using the same client data its advisors rely on daily.